**The ticket that bounced between three admins**

At a vending-machine operator, a request to stop recording Claude activity has passed from a developer to two administrators. Each tried the setting, found it unchangeable, and reassigned the ticket in the hope that a colleague had more rights.

The setting is the **Compliance API** toggle, normally the way to turn the Compliance API off. When an organization can't turn it off itself, the route leads outside the company: ask the organization's Anthropic account team, or Anthropic support at https://support.claude.com.

One known reason for a fixed toggle is Enterprise Frontier Safeguards. A Claude Console organization that has it can't turn off the Compliance API itself, because Safety Cases and Access Transparency need it. Before writing to Anthropic, the team should agree that it accepts the cost: activity and transcripts not captured while the Compliance API is off can't be recovered.